Suppose a Claude Managed Agents agent needs an isolated cloud container for its tools, with network access confined to package registries and code hosts. Limited networking with `allow_package_managers = true` gives that reach. In the beta Anthropic Terraform provider, the setting is nested in the `config` of an `anthropic_beta_environment` resource, next to its `name` and `description`:

```hcl
resource "anthropic_beta_environment" "sandbox" {
  name        = "quickstart"
  description = "Cloud sandbox for the quickstart agent."
  config = { cloud = { networking = { limited = { allow_package_managers = true } } } }
}
```